**A `KeyError` on a Python-style key name**

Yuki writes `entry["input_tokens"]` while building a per-model usage report and gets a `KeyError`, although the entry plainly has token counts.

In the Python Agent SDK, each value in `ResultMessage.model_usage` is a `ModelUsage` TypedDict, and its keys are camelCase. The SDK passes the value through from the underlying CLI process unmodified, so the names match the TypeScript `ModelUsage` type. The keys include `inputTokens`, `outputTokens`, `cacheReadInputTokens`, `cacheCreationInputTokens`, `webSearchRequests`, `costUSD`, `contextWindow` and `maxOutputTokens`. The `costUSD` value is an estimate in USD computed client-side. Yuki can import the type from `claude_agent_sdk.types` and annotate her function with it.

```python
from claude_agent_sdk.types import ModelUsage

def row(name: str, u: ModelUsage):
    return (name, u["inputTokens"], u["outputTokens"],
            u["cacheReadInputTokens"], u["webSearchRequests"], u["costUSD"])
```